**I want Claude to control a whole desktop from the SDK. Which class do I use, and is there something to start from?**

Use `BetaAbstractComputerToolset20260801`, the class for the computer use tool, in beta in the Claude Python and TypeScript SDKs. The Python import is:

```python
from anthropic.tools.computer import BetaAbstractComputerToolset20260801
```

A driver, the code that operates the desktop, is a subclass of it with one method per tool, for example `screenshot` or `left_click`.

Begin with a partner's driver. If you want to write your own, look at the `computer-toolset` directory of the claude-quickstarts repository. It holds a minimal example in Python and TypeScript that controls a desktop over VNC, and it isn't production code.